**Every move shown on a tutor's screen**

A software training company shows learners Claude working through a spreadsheet exercise. The loop performs one click or keystroke, displays the result, and then calls the API again. When Claude sends four actions in a turn, the developer's workaround is to run the first and drop the rest.

The computer use toolset, `computer_toolset_20260801` on the Claude API, often produces several `tool_use` blocks in one turn, known as a batch action. For an agent loop that can run only one action for each round trip, set `disable_parallel_tool_use` to `true` inside `tool_choice`. Claude then returns at most one member `tool_use` block for each turn, where a member is a single action such as `left_click` or `type`.

The setting belongs in `tool_choice`, not on the toolset entry. "At most one" also means that a turn may contain no action.